"Where does a prompt end up once the answer comes back?" asks a new hire on a team that makes a spreadsheet-formula helper on Claude Platform on AWS. The workspace has Enterprise Frontier Safeguards (EFS, in beta) turned on, so the team supplies its own bucket and stores its own data there. On this platform, two things happen before Anthropic removes its copy: the relevant response is generated, and the prompts and responses are written to the customer's bucket. After that, Anthropic deletes the prompts and responses promptly. What the team holds in the bucket includes Transcripts, which are readable copies of a prompt and response, and Sealed Safety Data, which adds model reasoning and is encrypted in Anthropic's format.